**Anthropic.Bedrock 1.2.0: token counting**

Version 1.2.0 of Anthropic.Bedrock, the Amazon Bedrock package of the Anthropic C# SDK, was released on 2026-12-16. Its one listed feature was support for token counting on the Bedrock client. It came a week after version 1.1.2 (2026-12-09), a performance release that reduced memory allocation for large image and PDF requests.